**When a scheduled Claude run is rejected**

A scheduled workflow seems to have no author, yet GitHub credits it to a repository user, typically whoever edited the `cron` schedule most recently. If a bot made that edit, the Claude Code GitHub Action sees a bot actor and fails the run before Claude starts. This comes from the human actor check, which covers all events and exists to prevent bots from setting Claude off in a loop. The fix, for scheduled runs and for any other bot-triggered event you want to permit, is to add the bot to the `allowed_bots` input.